A contributor who wants to test existing Model Context Protocol (MCP) behavior, unconnected to any new SEP, can submit a conformance scenario without writing a `sep-NNNN.yaml` traceability file. SDK maintainers likewise face the same tier definitions and thresholds that SEP-1730 (SDK Tiering) already set, such as a 100% pass rate for Tier 1 and 80% for Tier 2. Both points are part of how SEP-2484, created 2026-03-27, relates to SEP-1730.